Server-to-Server OAuth is the Zoom authentication flow that the partner-built Zoom plugin's authentication-flows guide labels "Recommended for Backend". It requires no user interaction. The guide describes it as best for automation, scheduled tasks and backend services. It is one of four supported OAuth flows in that guide, alongside Authorization Code, Authorization Code + PKCE and Device Code, all three of which involve a user.